**So when tres-invoice-bill-matching ranks fallback candidates for my transaction, amount counts ahead of date, correct?**

Correct. When this skill from the TRES Finance plugin for Claude Code starts from a transaction hash and falls back to querying `erpInvoices` or `erpBills`, it has Claude rank the results client-side in a fixed order. Amount proximity comes first. Date proximity comes second, with a preference for the most recent bill or invoice before the transaction. Name hits in the `freeText` output, the text search used when you name a vendor or customer, come third. That fallback is used when TRES returns zero invoice suggestions, and always for bills.